# Keep or drop: failure handling for structured outputs on Claude Opus 4.6

An application that sends schemas to Claude Opus 4.6 needs to know which of Anthropic's structured outputs advice on failures describes its model. Claude Opus 4.6 belongs to the earlier group: Claude Mythos Preview and models numbered 5.5 or lower.

**Is the case the 429 error tied to schema compilation?** Keep it. That error applies to every model. Everything else that the general schema rules say about compilation describes models later than Claude 5.5.

**Is the case about when to execute a tool?** Keep it. Running tools only at the `tool_use` stop reason is valid advice for Claude Opus 4.6. The warning in the strict tool use guidance (for tools with `strict: true`) about when to run tool calls holds for all models too.

**Is the case about a strict tool call that is missing, cut off, or doesn't match?** Apart from the two items above, drop it. That material is written for later models.

**Is the case truncated JSON?** Three notes don't describe Claude Opus 4.6: the one on leaving room for twice the output, the one on output that the response doesn't return, and the one on stopping before the limit.

**When do the dropped cases become relevant?** They matter once the application runs on a later model, and that is your decision. A request with a schema makes that move only when you name the later model in `model` or in a `fallbacks` entry for server-side fallback.